**Question:** Once Anthropic approves one of our customers for Enterprise Frontier Safeguards, that approval is permanent, right? We were going to treat it as a one-time gate in our signup flow.

**Answer:** No, it isn't permanent. Anthropic can withdraw a customer's approval for Enterprise Frontier Safeguards (EFS) after granting it. Once that happens, Anthropic can refuse that customer's requests in a workspace where EFS is turned on.

If approval is only checked at signup, the first sign of a withdrawal will probably be requests that fail. A platform that offers EFS to its own customers finds out sooner by continuing to check each customer regularly after onboarding. Treat approval as a state to monitor for as long as you serve the customer with EFS.